**Advisor: two checks before adoption**

An advisor on Claude Platform is a second model that a lower-cost Claude model can consult. It is worth trying when the lower-cost model stalls only on hard decisions. The limit is that the advisor contributes nothing on occasions when it isn't consulted. Two measurements should come first: the price of running the advisor's model by itself at low effort, and the consult rate, meaning how often the lower-cost model actually asks for advice.